**Claude Code and Claude Cowork in Claude for Government Desktop**

On July 7, 2026, Anthropic announced that public sector teams could use two of its products, Claude Code and Claude Cowork, inside Claude for Government Desktop. Both arrived as a public beta. The claude.com changelog entry carried the headline "Claude Code and Cowork are now available in Claude for Government," was marked Beta, and listed Desktop as its surface.

Two properties define how the government product relates to Anthropic's other offerings. The first is a shared foundation: Claude for Government Desktop is built on the same application that Anthropic's commercial customers use. The second is its delivery, which runs through a FedRAMP High authorized environment. FedRAMP is the United States government's authorization program for cloud services, and High is the level at which this environment is authorized.

Anthropic tied these properties to two kinds of work. By the company's account, a public sector team using Claude Code and Claude Cowork in the beta can modernize the software behind a public service, or it can work directly with files on the desktop. The first kind of work concerns the systems that support a service, and the second concerns files that a team has on its desktop.